A solo developer behind a board-game scoring app asks which of his text would show up in a record if Anthropic staff viewed it. He has in-app hints that come from the Claude Messages API, and he writes the app's code in Claude Code sessions.

Access Transparency, offered on Claude Platform to eligible customers, covers prompt and response content from exactly those two sources. Three further tests narrow the coverage. The API or feature must be one that zero data retention (ZDR) covers, marked ZDR eligible in the feature eligibility table of Anthropic's data retention guide. The product or platform must be listed as covered in the Surface eligibility table. Finally, no exclusion may apply, such as a partner-operated platform like Amazon Bedrock.

Where all tests pass and the feature is on, a manual view by an Anthropic reviewer generates an `anthropic_access` event in the Compliance API Activity Feed.